**`AnthropicBedrock` in the Python SDK**

`AnthropicBedrock` is the client class in Anthropic's Python SDK for calling Claude on Amazon Bedrock's `bedrock-runtime` endpoint. It accepts AWS keys and a region, and `client.messages.create` sends the request. The example calls Claude Opus 4.6. Models numbered 4.6 or lower don't support API version `2026-10-21` on Bedrock, which the latest SDK sends by default, so install with `pip install -U "anthropic[bedrock]<2"` for them.

```python
from anthropic import AnthropicBedrock

client = AnthropicBedrock(
    aws_access_key="<access key>",
    aws_secret_key="<secret key>",
    aws_session_token="<session_token>",
    aws_region="us-west-2",
)

message = client.messages.create(
    model="global.anthropic.claude-opus-4-6-v1",
    max_tokens=256,
    messages=[{"role": "user", "content": "Hello, world"}],
)
print(message.content)
```